A developer who wants to call the Claude API from a shell prompt can use a tool in which each API resource has its own subcommand. That tool accepts input files written in either YAML or JSON, formats what it prints, and can filter a response down to the parts of interest. Anthropic ships it as a binary named `ant`, commonly called the `ant` CLI.